**Q: I've written a couple of skills and a hook for my own repo. Don't I have to package them as a plugin before Claude Code will use them?**

No. Skills, agents, hooks, and MCP servers all work standalone in Claude Code, whether they live in your project or in your home directory. As long as the setup serves a single project, or only you, leave it as it is.

A plugin, which is a directory that bundles those components with a `plugin.json` manifest, becomes the right choice in three situations: you want to share the setup with other people, you want to install it in several projects, or you want to publish versioned releases of it.